Context editing runs inside the Claude API itself. Its two server-side strategies, tool result clearing (`clear_tool_uses_20250919`) and thinking block clearing (`clear_thinking_20251015`), remove selected content from the conversation before Claude is given the prompt. The copy held by your application is left alone: it remains complete and unmodified, and there is no step for reconciling it with the version the API edited. The feature is in beta and is enabled with the header `context-management-2025-06-27`.